**Q: I said "make it faster" and later agreed to let `/claude-api latency-optimize` hand over to `cost-optimize`. What exactly have I approved?**

Less than you might think. "Make it faster" permits uncommitted edits to your working tree. Spending and committing each need a yes of their own:

- Nothing billed on the Claude API runs without your approval. If you name a budget, it covers every run inside that amount and nothing beyond it.
- Commits and branch switches require asking you first.

Agreeing to a sibling workflow in the claude-api skill, such as `cost-optimize` (the one for spend), only starts it. That workflow's sign-offs and billed runs still need their own yes.